A theater's ticketing agent has used the same stored login for its seating tool since spring. In autumn the developer hooks the agent server up to the company's central secrets service and drafts a note saying that the database is now free of secrets.

The note would be wrong. In self-hosted Claude Managed Agents, such stored logins are vault credentials. Once you configure a secret manager, the server keeps the secret of each new vault credential there instead of in the database. The change isn't retroactive: secrets that the server stored earlier stay in the database.

The spring credential's secret is therefore still in the database, while a credential created after the autumn change has its secret in the secret manager. An accurate note lists which credentials predate the secret manager and says that the database still holds their secrets.